# Design note: storing Message Batch records from the Claude API

**Context.** Our service submits work to the Message Batches API with `POST /v1/messages/batches` and saves the returned Message Batch object so that results can be collected later. A batch can take up to 24 hours to complete. This note settles how three kinds of fields are stored.

**The batch ID is an opaque string.** An example `id` is `msgbatch_013Zva2CMHLNnXjNJJKqJ2EF`, which opens with the prefix `msgbatch_`. Because the format and length of these IDs may change over time, the column has no fixed width, and no validation rule depends on the prefix.

**Timestamps are parsed as RFC 3339.** All five time fields use that datetime format, as in `"2024-08-20T18:37:24.100435Z"`. Their nullability differs:

| Field | Meaning | Can be null |
|---|---|---|
| `created_at` | When the batch was created | No |
| `expires_at` | When it expires and ends processing, 24 hours after creation | No |
| `ended_at` | When processing ended | Yes |
| `cancel_initiated_at` | When cancellation was initiated | Yes |
| `archived_at` | When it was archived and results became unavailable | Yes |

**The results location is read from the object.** `results_url` gives the address of a `.jsonl` file with the results. In the Claude API example it takes the form `https://api.anthropic.com/v1/messages/batches/<batch id>/results`. The field is specified only after processing has ended, so the column allows null and the collector skips any row without a value.

**Results are joined on `custom_id`.** The file is not guaranteed to keep the order of the requests, so we store each request's `custom_id` at submission and use it to pair results with requests.